**Elapsed time shown to the model**

Showing the model elapsed time is a technique for shortening agent runs on Claude Platform. It has two parts: telling the model that time matters, and letting it see how much time has passed. In Anthropic's internal tests, runs took between 7% and 47% less time. The price was a few points of score, which makes this a tradeoff rather than a free win. The range is directional, so measure it on your own tasks.